# On-call runbook: classifying a Claude API response from the market-brief service

The service enables two server tools, `web_search` and `web_fetch`, whose code Anthropic runs. It also defines one client tool, `get_watchlist`, which our code runs. When a brief looks unfinished, open the logged response and work through these steps.

**Step 1. Find the `server_tool_use` blocks.** They show which server operation ran and what came back. If the turn called only server tools, the server-side loop gave that output to Claude before the response reached us. The exception is a loop that stopped before completing, most often because it paused.

**Step 2. Do not patch in a result.** We never construct a `tool_result` block for `web_search`, `web_fetch`, `code_execution` or `tool_search`. Such blocks come from us only for client-executed tools: our own definitions such as `get_watchlist`, and the Anthropic-schema tools `memory`, `bash`, `text_editor`, `computer` and `browser`.

**Step 3. Check for the two main exceptions.** Normally our part with server tools is to enable them and read the final answer. We do have to act in these cases:

- `stop_reason` is `"pause_turn"`. The work is incomplete, so re-send the conversation with the paused response included.
- Claude called a client tool in the same turn. Run `get_watchlist` and return its result.

**Step 4. Read the exit reason.** The client tool loop continues only on `"tool_use"`. Values such as `"end_turn"`, `"max_tokens"`, `"stop_sequence"` and `"refusal"` all end it. An exit means Claude either gave a final answer or stopped for some other reason that our application should handle. Record the value in the ticket before marking the brief complete.